ClaudeBot, Claude-User, and Claude-SearchBot are examples of Anthropic's robots, its crawlers and fetchers. A website owner's preferences for these robots are independent of the choice to allow or disallow Claude-Agent traffic, which comes from Anthropic-hosted browsers completing tasks for users of some Claude products. The robot preferences and the agentic browser choice can be managed separately.